Context management, file operations, tool calls and code execution are the building blocks that Anthropic's JetBrains case study credits for the effectiveness of Claude Code. Developers now have the same four natively in JetBrains IDEs such as IntelliJ IDEA and PyCharm. They arrived there because JetBrains chose the Claude Agent SDK as the base for its Claude Agent.